**Q: SDK or my own `postMessage` code for a production MCP App widget in Claude?**

Use the SDK. The `App` class from `@modelcontextprotocol/ext-apps` handles the full host request surface, meaning all the requests that the host sends to the widget, and it is the recommended choice for production. Setup in TypeScript is short:

```ts
import { App } from "@modelcontextprotocol/ext-apps";

const app = new App({ name: "cart-demo", version: "1.0.0" });
await app.connect();
```

A minimal `postMessage` bridge that you write yourself silently drops host requests such as `ping`, a liveness check, and `ui/resource-teardown`, the request to clean up before unmount. Ignoring those two loses nothing on claude.ai on the web or on Claude iOS, but `App` remains the recommendation for production.